**Q: 400 vs 404 for `organization_id` on Claude's Get Connector Request Block?**

On `GET /v1/organizations/connector_request_blocks/{directory_connector_id}`, the `organization_id` query parameter lets a `read:compliance_org_data` or `read:org_audit` key created for all of a parent's linked organizations read a child organization. The errors split this way:

- **400:** the value is neither an organization UUID nor an `org_`-prefixed ID.
- **404:** the organization is not a child of the key's parent, or the Connectors API is not available there.

The Connectors API is in beta and available only to Claude Enterprise organizations, not to Claude Platform (Claude Console) organizations or those with HIPAA readiness enabled. An unblocked connector or a missing `anthropic-beta: ce-connectors-2026-09-16` header also produces `404`.